**What tone should I expect from Claude's latest models?**

*Planning a product on a current Claude model. A teammate insists Claude always writes long, upbeat wrap-ups and that we'll need to trim them. True?*

That picture is out of date. Current Claude models, which include Claude 4.6 and later models and Claude Haiku 4.5, generally communicate more concisely and naturally than previous models did. Their progress reports are direct and grounded in facts instead of self-celebratory. Their phrasing is slightly more fluent and colloquial, so it reads as less machine-like. They are also less verbose and might skip a detailed summary for efficiency unless you prompt for one.

Individual models depart from these defaults. Claude Opus 5 is one example: its default user-facing responses can run long. Check the prompting guide for the specific model you plan to use.